**Q: I'm generating several documents in a row with Claude Skills from Python. How do I find out how many tokens the whole run used, not just one call?**

Keep a running total. The Claude Cookbook notebook "Claude Skills for financial applications" (published October 15, 2025; Anthropic Python SDK 2.0.0 or later, model `claude-sonnet-5-5`) starts a dictionary at zero, adds each response's `usage.input_tokens` and `usage.output_tokens` after every pipeline step, and prints the input, output and combined totals at the end. Below, `excel_response` is the response from the Excel step, and the same two additions follow the PowerPoint and PDF steps.

```python
pipeline_tokens = {"input": 0, "output": 0}

pipeline_tokens["input"] += excel_response.usage.input_tokens
pipeline_tokens["output"] += excel_response.usage.output_tokens

print(f"Total Input Tokens: {pipeline_tokens['input']:,}")
print(f"Total Output Tokens: {pipeline_tokens['output']:,}")
print(f"Total Tokens: {pipeline_tokens['input'] + pipeline_tokens['output']:,}")
```